To establish their teaching context and see how each approach to teaching the AI Fluency Framework might suit their students, an educator can spend about 10 minutes talking it through with an AI assistant such as Claude. The first lesson of Claude Academy's course on teaching AI Fluency sets out this conversation as an exercise called "Mapping Your Teaching Context".